**`allowedMcpServers` and developers' mods**

`allowedMcpServers`, the list of permitted MCP servers in the JSON on the Enterprise Admin Console's **Claude Code** page, has a side effect on mods. For as long as the JSON contains the list, a developer's Claude Code mod can't add tools. Administrators often add the list to keep a local MCP server running while **Allow local MCP servers** is off, and this is one of the cases to check before editing the JSON.